`POST /v1/deployments/{deployment_id}/unpause` resumes a paused scheduled deployment in Claude Managed Agents (beta), starting from the next occurrence of its cron expression. It does not backfill: triggers that fell inside the paused period are never fired afterward. An hourly deployment paused for five occurrences therefore creates no catch-up sessions when it comes back.

```bash
curl -fsSL -X POST "https://api.anthropic.com/v1/deployments/$DEPLOYMENT_ID/unpause" \
  -H "x-api-key: $ANTHROPIC_API_KEY" \
  -H "anthropic-version: 2026-10-21" \
  -H "anthropic-beta: managed-agents-2026-04-01"
```